Naming a linked customer on a Claude API request doesn't make that customer pay. The app's operator service account, its non-human account, identifies the customer's user profile record in a header, yet the developer still pays if the body says nothing about billing or sets `bill_to` to `self`. The charge moves to the customer only when `bill_to` is `user_profile`. In the Linked billing beta, the identifying header is `anthropic-user-profile-id` and the deciding body field is `billing_policy`, whose use requires the beta header `user-profiles-billing-2026-10-01`.